# Glossary of identifiers in Claude Platform OAuth billing

These names appear when an app links customers through Claude Platform OAuth, a Beta Service that can change and might not be suitable for production use.

**`billing:attribution`**: The scope for a connection that lets an app charge a customer's Claude organization for the Claude API requests that the customer directs it to make.

**`offline_access`**: The scope that adds a refresh token. A billing connection accepts it only alongside `billing:attribution`.

**`refresh_token`, `refresh_token_expires_in`**: Token response fields. The first depends on the customer's approval of `offline_access`, and the second is absent when the first is. By contrast, `access_token`, `token_type` (`Bearer`), `expires_in` (at most `3600` seconds), and `scope` come with both grants.

**`connection_id`**: An `ocon_` ID such as `ocon_01HV9Z`. Only the `authorization_code` grant returns it. Sent to `https://auth.claude.com/v1/oauth/revoke`, it ends one connection.

**`user_profile_id`**: A `uprof_` ID for the profile that represents a customer. As a revocation target, it ends all of the app's connections on that profile.

**`token`**: The third revocation target. An access or refresh token ends its connection and every token of it, except that an access token under the deprecated `org:billing_attribution` scope ends only itself. A revocation request carries client authentication and exactly one of the three targets.

**`token_type_hint`**: Accepted at revocation and ignored.

**`connection_token_workspace_id`**: The API's name for the app's default workspace, where billing access tokens run. Archiving the workspace that tokens run in revokes them, the current access token too.

**`user_profile_billing_not_authorized`**: The Claude API's refusal of a request that bills a customer whose connection has ended. The connection's tokens stop working as well, though a deprecated-scope access token might work until expiry.